**`client.beta().memory_stores().memory_versions()`: `retrieve` and `list` (Anthropic Rust SDK)**

`client.beta().memory_stores().memory_versions()` gives Rust code using the Anthropic Rust SDK beta access to the memory versions of a memory store. Its `retrieve(MemoryVersionRetrieveParams)` method sends `GET /v1/memory_stores/{memory_store_id}/memory_versions/{memory_version_id}` and returns one `BetaManagedAgentsMemoryVersion`. Its `list(MemoryVersionListParams)` method sends `GET /v1/memory_stores/{memory_store_id}/memory_versions` and returns `Page<BetaManagedAgentsMemoryVersion>`. Each type is what the call yields once awaited.

```rust
// params: MemoryVersionRetrieveParams
client.beta().memory_stores().memory_versions().retrieve(params).await
// returns BetaManagedAgentsMemoryVersion
```